# Writing requests for Claude Code

Claude Code in the terminal takes development work as natural-language descriptions. A sentence such as "add input validation to the user registration form" requests a feature, and "there's a bug where users can submit empty forms - fix it" requests a repair. Refactoring, unit tests, documentation updates and reviews of the user's changes are requested the same way. Anthropic recommends three habits to beginners who write these prompts.

The first habit is specificity. "fix the bug" does not say which bug. The recommended replacement names the area, the symptom and the trigger: "fix the login bug where users see a blank screen after entering wrong credentials".

The second habit applies to complex tasks, which should be broken into steps. A user profile feature can be written as a numbered list:

```text
1. create a new database table for user profiles
2. create an API endpoint to get and update user profiles
3. build a webpage that allows users to see and edit their information
```

The third habit is to let Claude explore first, so that it understands the code before making changes. A developer who wants a dashboard of returned products can begin with this prompt:

```text
analyze the database schema
```

The build request comes second:

```text
build a dashboard showing products that are most frequently returned by our UK customers
```

None of these habits requires pasting source files into the prompt. Claude Code reads project files as needed, so manual context is unnecessary. That same ability lets it answer questions about a codebase, including "what technologies does this project use?" and "explain the folder structure".